**Decision guide: choosing user provisioning for Claude after SSO is enabled**

Provisioning means how users get added to an organization. On Claude Team plans, Enterprise plans and Claude Console organizations with single sign-on (SSO) enabled, you pick an approach in the **User provisioning** section of the **Organization and access** settings.

*Do you want to add and remove people yourself?* Keep **Invite only**, which is the default. Membership changes are made directly in your Claude or Console settings.

*Do you want accounts created automatically with the least setup?* Select "Just-in-Time (JIT)" as the provisioning mode. Anyone assigned to the Anthropic app in your Identity Provider (IdP) is provisioned at first login and receives the User role by default. No other configuration is needed, which makes JIT the simplest automated option.

*Do you need finer control?* Additional JIT or SCIM configuration, including group mappings, covers three needs:

| Need | What it involves |
|---|---|
| Roles or seat tiers set automatically | Assignment based on IdP group membership |
| Automatic provisioning and deprovisioning | SCIM directory sync |
| Several organizations under one parent | Control over which users are provisioned to each |

A typical case for the third row is a company with both a Team or Enterprise organization and a Console organization linked to the same parent. Whenever more than one Claude or Console organization is connected to a "parent org," consider creating a unique IdP Group for each one, and look into enabling group mappings. The Help Center guide "Set up JIT or SCIM provisioning" covers all three needs.